Omar, a hydrologist, added Claude's research plugins and attached a table of river flow readings. He asks for a trend analysis, but Claude isn't able to run it in the chat.

The setting to check is **Create and edit files**. It lets Claude run code. Claude Science, the set of plugins and interactive viewers for analyzing data and exploring results in Claude, can't run analyses or skills in chats without that setting.

Omar may not see the label he expects, because some accounts name the same setting **Code execution and file creation**. Whichever name his account shows, it has to be on for Claude to analyze his readings. It is one of three settings to check during Claude Science setup, along with **Allow plugin-listed web requests** and **Use the internet while making files**.